# Code review: a post-deploy script that declares success too early

A team runs one Claude Enterprise MCP tunnel from two Kubernetes clusters, each with an install in the `mcp-tunnel` namespace. This bash script runs against the newer cluster after `helm install`:

```bash
kubectl -n mcp-tunnel logs -l app.kubernetes.io/component=gateway -c tunnel-client --prefix --tail=-1 |
  grep "relay authenticated" && echo "Tunnel verified"
```

**Comment 1: the filter is too narrow.** A healthy install has no `at capacity` line, and this `grep` can never show one. The script also skips the pod listing, where each gateway pod should show `2/2` under `READY`. Use both commands:

```bash
kubectl -n mcp-tunnel get pods -l app.kubernetes.io/component=gateway
kubectl -n mcp-tunnel logs -l app.kubernetes.io/component=gateway -c tunnel-client --prefix --tail=-1 |
  grep -E "relay authenticated|at capacity"
```

Read the matches too, since the `relay authenticated` lines should list your route names.

**Comment 2: the message overstates the result.** `relay authenticated` means that Anthropic accepted the connect token. It is no evidence about the tunnel domain or the certificate. Only a tool call made through a connector proves that those two are correct. Change the text to "Connect token accepted" and make the tool call a separate step.

**Comment 3: one successful call does not cover both clusters.** This cluster is another install of an existing tunnel, so the test is repeated until the `mcp-proxy` log of this install shows `request completed` with status `200` or `202`. The general rule for several clusters or hosts is to read the log on each one and keep repeating the call until each shows a new line, unless the procedure you are following names the install to test.